Suppose a service calls Claude on Amazon Bedrock today and authenticates with an Amazon Bedrock API key. Its migration checklist for Claude Platform on AWS, the Anthropic-operated offering accessed through an AWS account, has two credential items, and they are the same for `bedrock-mantle` and `bedrock-runtime` integrations. One is granting the IAM permissions that allow the replacement key to be used. The other is obtaining that replacement, a new Claude Platform on AWS API key.